Some apps stream Claude's thinking as a way to show progress. On Claude Opus 5.6 and Claude Sonnet 5.6, thinking summaries are no longer streamed, because each one arrives only when its thinking block finishes. For apps in that position, Anthropic said in its changelog on Dec 21, 2026 that they can show something else: a streamed token count, a beta feature.